Claude Opus 4.8 solved the same share of tasks as Claude Opus 4.7 on Anthropic's SWE-bench Pro coding subset, and it cost 14% less per solved task. Each model had one run at its shipped defaults, between August 17 and 19, 2026, in one harness and organization. The figures count 478 problems and are priced as a Claude Platform customer is billed. Scores from this subset are not comparable to the public SWE-bench Pro leaderboard.